Ramp is the customer example in Anthropic's article "Fix software bugs faster with Claude," published October 28, 2025. The article states that Ramp uses Claude Code, Anthropic's command line tool for agentic coding, to accelerate delivery across hundreds of services. Its account of the company appears under the heading "Real results: Ramp's faster incident resolution."